**Unknown client ID or bad assertion: telling them apart**

An unrecognized client ID and a client assertion (your identity provider's signed JWT) that fails a claims check both produce `invalid_client` in the Claude Platform OAuth beta. For the revocation endpoint, no record helps, so you inspect the assertion against the required claims yourself. For the PAR (pushed authorization request) and token endpoints, the Claude Console tells you which check failed: open your app's **Client authentication history**.